**Got an `agent.mcp_elicitation` event in my Bedrock session. How do I reply?**

Send a `user.mcp_elicitation_response` event through the beta Managed Agents Send Events endpoint on Amazon Bedrock (`POST /anthropic/v1/sessions/{session_id}/events`). Your application must send it while signed in as the person who created the session.

```json
{
  "events": [
    {
      "type": "user.mcp_elicitation_response",
      "mcp_elicitation_id": "sevt_example",
      "response": {"type": "accept"}
    }
  ]
}
```

Set `mcp_elicitation_id` to the id of the elicitation event, which is 1 to 128 characters and starts with `sevt_`. The `response` field is an object whose `type` is `accept`, `decline` or `cancel`. An id that matches no such event in the session fails with a 400 error, and when that error has details, `error.details.error_code` is `mcp_elicitation_not_found`.